A marketing coordinator manages campaigns in Hive, where she also leaves feedback and responds to teammates' posts. She uses Claude for planning and wants to know whether it has any way to work with campaign columns, comments and reactions in her workspace.

The tool list for the Hive plugin in the Claude marketplace includes both groups. The campaign column tools are `addCampaignCrmColumn`, `addCampaignDeckColumn` and `addCampaignResearchColumn`. The comment and reaction tools are `addCreatorComment`, `addPostReaction` and `addPostCommentReaction`; the last two are separate tools, one named for posts and one for post comments.

These tools come with the plugin, which connects Claude to a user's Hive workspace to find and update projects, comments, CRM records and more. The coordinator adds it by selecting "Add to Claude" at claude.com/marketplace/plugins/hive. According to the listing, it authenticates through her Hive account and respects her existing workspace permissions.